The fast mode rate limit in Claude Code is separate from the rate limits for standard speed. Hitting it doesn't stop the work. Fast mode falls back to standard speed automatically, the `↯` icon turns gray to indicate a cooldown, and the session continues at standard speed and pricing. When the cooldown expires, fast mode re-enables on its own. Running `/fast` again disables fast mode manually for anyone who prefers not to wait for the cooldown.